To wrap each HTTP request from an Anthropic PHP SDK client in your own logic, write code that accepts the request and `$next`, the closure that continues the request. A plain callable works. So does an object whose class implements `Anthropic\Middleware` and puts the same signature on `handle()`. Both count as middleware and are passed through the `middleware` request option.

```php
use Anthropic\Middleware;
use Psr\Http\Message\RequestInterface;
use Psr\Http\Message\ResponseInterface;

final class PassThrough implements Middleware
{
    public function handle(RequestInterface $request, \Closure $next): ResponseInterface
    {
        return $next($request);
    }
}

$client = new Client(requestOptions: ['middleware' => [new PassThrough()]]);
```